**A long Claude Opus 5.6 conversation now returns a 400 because our system prompt changed. Can the user keep going without starting over, and do I pay for the invalid thinking?**

The conversation can continue. With the beta header `thinking-binding-controls-2026-08-01`, set `thinking.block_binding.prefix_mismatch_behavior` to `"drop_block"` on that conversation's later requests. The Claude API then drops the thinking blocks that fail the prefix check, which are those whose preceding `system`, `tools`, or messages changed, and the request succeeds.

You aren't billed for the dropped blocks themselves. Dropping them can still cost more, though, so treat it as recovery for the affected conversation. Don't send `"drop_block"` on all your conversations to hide errors.